`network_policies` in the `policy.yaml` of the anthropics/claude-quickstarts OpenShell demo contains a single rule. It lets `/usr/local/bin/ant` and the processes it starts send six method and path pairs to `api.anthropic.com:443`. Those six routes are the ones that `ant beta:worker run`, the Claude Managed Agents worker, calls for an agent with no skills and no memory store. The rule sets `enforcement: enforce`, which blocks any other request to that host. NVIDIA OpenShell's default, `audit`, would log the violation and let the request through.